**Multi-Stage Validation in Claude Code Hooks**

Anthropic's anthropics/claude-plugins-official repository on GitHub contains the plugin-dev toolkit, whose hook-development skill includes a reference file, references/advanced.md, titled "Advanced Hook Use Cases". It treats advanced Claude Code hook patterns: multi-stage validation, conditional execution, hook chaining via state, dynamic configuration, context-aware prompt hooks, performance optimization and cross-event workflows, among others.

Multi-stage validation layers two kinds of hook. A command hook runs a script, and a prompt hook hands a prompt to an LLM. Both sit under a single `PreToolUse` entry whose matcher is `"Bash"`, pairing a fast deterministic check with intelligent analysis:

```json
{
  "PreToolUse": [
    {
      "matcher": "Bash",
      "hooks": [
        {
          "type": "command",
          "command": "bash ${CLAUDE_PLUGIN_ROOT}/scripts/quick-check.sh",
          "timeout": 5
        },
        {
          "type": "prompt",
          "prompt": "Deep analysis of bash command: $TOOL_INPUT",
          "timeout": 15
        }
      ]
    }
  ]
}
```

The script quick-check.sh begins as most command hooks in the reference do. It captures the JSON input from stdin with `input=$(cat)` and pulls out one field with jq. Other examples apply the same technique to `.tool_input.file_path`, `.tool_name` and `.tool_result`.

```bash
#!/bin/bash
input=$(cat)
command=$(echo "$input" | jq -r '.tool_input.command')

# Immediate approval for safe commands
if [[ "$command" =~ ^(ls|pwd|echo|date|whoami)$ ]]; then
  exit 0
fi

# Let prompt hook handle complex cases
exit 0
```

Both branches end in `exit 0`. A command that matches the pattern exits at once, and any other command also exits 0 so that the prompt hook can deal with the complex cases. The reference describes the division of labor this way: the command hook quickly approves obviously safe commands, while the prompt hook analyzes everything else.